Before changing a company policy, a general counsel at a manufacturer asks a basic question: is the rule driving this change even in force right now?

The `policy-redraft` skill in the regulatory-legal plugin of Anthropic's claude-for-legal repository checks this before drafting a proposed policy fix. It uses the same rule-status check as the plugin's `policy-diff` skill, which compares rules against policies, and it lists three red flags that a rule may not be in force. The first is that the applicability or compliance date passed more than 30 days ago with no confirmation that it wasn't delayed. The second is that the rule is more than 12 months old. The third is that it is a politically contentious final rule, since major rulemakings are frequently challenged. Any one of these prompts Claude to look further into the rule's status.